**All I have so far is a hunch about a problem worth solving. There's no product and no customers. Would Anthropic's founder's playbook have anything for me this early?**

Yes. "The founder's playbook: Building an AI-native startup," published by Anthropic on May 14, 2026, covers three activities that suit someone with only a hunch. It explains how to validate a problem hypothesis, meaning a founder's working belief that a given problem exists. It shows how to map a competitive landscape. It also covers how to run customer discovery with AI. The playbook's four stages are Idea, MVP, Launch, and Scale, so its coverage begins with Idea, ahead of the MVP.